Keeping credential files and secret environment variables out of reach of commands that run in Claude Code's sandbox is a matter of one setting. With it, sandboxed commands are blocked from reading either of them. Anthropic's agentic coding tool gained this option in release 2.1.187, under the name `sandbox.credentials`.